# Decision guide: matching an Unreal project to a Zoom Meeting SDK scenario

A team that wants Zoom meetings inside an Unreal application can start from the Unreal Meeting SDK skill of the Zoom plugin, a partner-built Claude plugin in Anthropic's `knowledge-work-plugins` GitHub repository. The skill names three high-level scenarios, and the questions below help to identify the closest one.

**Is the project an event with hosts and a branded setting?** The match is Scenario 1, the virtual event experience. In this design Unreal renders the branded environment, and participant media reaches the surfaces of the scene through the Zoom Meeting SDK. An Unreal UI panel gives hosts control of the sessions.

**Are the participants engineers working in a simulation app?** Scenario 2, industrial remote collaboration, is the one that applies.

**Are the participants learners?** Scenario 3, the training/education simulation, fits this case. Learners join by way of an Unreal experience. Blueprint, the Unreal layer that the skill uses for interface work, is where the session controls and overlays are simplified. The scenario also keeps a fallback path for wrapper/API differences across versions.

Some projects raise a single concern rather than a clear audience. When the main question is how participant media appears in the scene, the virtual event scenario is the one that addresses it, with the Meeting SDK feeding scene surfaces. When the main question is how to cope with a wrapper or API that differs between versions, the training/education scenario is the one of the three that lists a fallback path.